**Where Claude's information comes from when it reasons**

The prompt, any tool results, and training are what a model like Claude Opus 5.6 draws on when it responds through the Claude API. That list stays the same when Claude reasons through a problem ahead of its reply. The feature behind such reasoning, thinking, changes how Claude works through the available material, and it brings no new facts into the request.